Someone who wants a ride right away may need a current fare and a comparison of the Uber products before choosing. Checking up-to-the-minute fare estimates for on-demand (immediate) trips, comparing ride options across Uber products, and viewing estimated time of arrival (ETA), pricing ranges and key product features are all listed capabilities of the Uber plugin for Claude.